# Folder Push in the Hardware Buddy BLE Protocol

The Claude desktop apps for macOS and Windows talk to maker devices over Bluetooth LE with a protocol of newline-delimited JSON, documented in REFERENCE.md of the anthropics/claude-desktop-buddy repository. One part of that protocol, folder push, moves files from the computer to the device.

A push starts in the Hardware Buddy window, which has a drop target. When the user drops a folder there, the app streams the folder's flat contents to the paired device. The transport is content-agnostic: GIFs, config blobs, firmware images or anything else can travel over it, provided that the total is under 1.8MB. "Flat" has a precise meaning here. Every regular file in the folder is sent, the app does not recurse into subfolders, and dotfiles are skipped.

Two commands frame the transfer, and the device acknowledges (acks) each of them:

```
desktop:  {"cmd":"char_begin","name":"bufo","total":184320}
device:   {"ack":"char_begin","ok":true}

          ...repeat file/chunk/file_end for each file...

desktop:  {"cmd":"char_end"}
device:   {"ack":"char_end","ok":true}
```

Inside this frame, a sequence of `file`, `chunk` and `file_end` commands runs once per file. The desktop base64-encodes each chunk and holds back the next message until the ack for the previous one has arrived. Since everything comes in order, the device decodes a chunk, appends it and moves on, with no need to buffer a whole file.

Taking part is optional for the device. One that doesn't want pushed files leaves `char_begin` unacknowledged. The desktop then times out after a few seconds and tells the user that the push failed.